Most Model Context Protocol (MCP) tools, by a vast majority, were expected to keep no server-side state, and running tools as horizontally scaled services behind load balancers was described as extremely common. Those two observations set the case to optimize for: stateless tools, called ephemeral, spread across load-balanced server instances. The design built around that case is Multi Round-Trip Requests, proposed in SEP-2322 on 2026-02-03.